`applyFlagSettings()` in the TypeScript Agent SDK can override a session's model and later clear the override. The session must be in streaming input mode. Passing `model: "claude-opus-4-6"` sets that model for the rest of the session, and passing `model: null` resets it to Claude Code's default model.

```typescript
import { query } from "@anthropic-ai/claude-agent-sdk";

const q = query({ prompt: messageStream });

// Override the model for the rest of the session
await q.applyFlagSettings({ model: "claude-opus-4-6" });

// Later: clear the override; the model resets to Claude Code's default
await q.applyFlagSettings({ model: null });
```